**Q: How does cash-flow-snapshot quantify each customer's payment habits?**

With two figures. For each AR (accounts receivable) customer, or each income source when the data comes from a CSV, the cash-flow-snapshot skill in Anthropic's Small Business plugin calculates:

- **Mean payment lag:** the average number of days from the invoice or transaction date to receipt.
- **Payment variance:** the standard deviation of payment lag across the last 6–12 payments.

The variance sets the width of the confidence band, which is the low-to-high range around the forecast's net cash figure. The mean lag is used to adjust expected inflows in each forecast window.